**What is `@beta_async_tool` for? It showed up in a Python repo that uses Claude's tool runner.**

That decorator is the async counterpart of `@beta_tool` in the Anthropic Python SDK. The tool runner is a beta feature that runs your tools when Claude calls them, and its tools are normally defined with `@beta_tool` on a plain `def`. Code that uses the async client makes two changes: `@beta_tool` is replaced with `@beta_async_tool`, and the function is defined with `async def`.

```python
@beta_async_tool
async def calculate_sum(a: int, b: int) -> str:
    """Add two numbers together.

    Args:
        a: First number
        b: Second number
    """
    return str(a + b)
```

Both changes go together when you move a tool over to the async client.